**Q: My understanding is that supervision in the legal-clinic plugin's profile is either informal or a formal queue. Is that right? And where do the faculty lead and our courts get recorded?**

Yes, that's right. In the profile of the legal-clinic plugin from anthropics/claude-for-legal, Supervision style is either informal or a formal review queue. When it is formal, the section specifies who reviews what before it goes out.

The faculty lead belongs to the Clinic profile section, which covers clinic name, host school, faculty lead, active practice areas and case type limits. Courts belong to the Jurisdiction section, which covers primary state, courts, agencies and the local rules path. All three sections can be adjusted with `/legal-clinic:customize`.